`option_value` is the pricing tool used in step 4 of `/analyze-option-vol`, a command in the LSEG Financial Analytics Plugin. The command calls it with three inputs: the underlying, the strike and the expiry. From the response it extracts six values, namely the premium, delta, gamma, vega, theta and implied vol. Delta, gamma, vega and theta are the Greeks, measures of how sensitive the option's price is.